**What's a working curl command to pull an organization's security posture from the Compliance API?**

Send a GET request with the organization's UUID in the path and your Compliance API key as a Bearer token:

```bash
curl https://api.anthropic.com/v1/compliance/organizations/$ORGANIZATION_ID/security_posture \
    -H 'anthropic-version: 2026-10-21' \
    -H "Authorization: Bearer $ANTHROPIC_COMPLIANCE_API_KEY"
```

Keep the `anthropic-version` header, because omitting it or sending a version that isn't available returns 400. Don't append query parameters, since any of them also produces a 400. You'll get a 400 as well if the Compliance API isn't enabled for the key's parent organization, and a 404 if the key can't read the organization you named.